**Q: How do I tidy up my Claude Code sessions in VS Code? I want better names, I want old ones out of sight, and I want a way to get them back.**

All three actions live in the sessions list, which you open with the Claude icon in the Activity Bar of the Claude Code VS Code extension.

* To change a name, hover over the session and click the rename icon.
* To move it out of view, hover over it and click the archive icon.
* To bring it back, turn off any filters, expand **Archived sessions**, hover over the session, and click **Unarchive session**.

Turning off filters matters because archived sessions are hidden while one is on. Archiving also doesn't protect a session from automatic cleanup, which still deletes archived sessions.